Kwame builds React front ends in a container where nvm, a Node.js version manager, is pre-installed. He wants Anthropic's coding CLI in there, and he worries that he must add a second copy of the runtime. He does not have to. The `claude-code` Dev Container Feature from the GitHub repository anthropics/devcontainer-features installs the Claude Code CLI globally and requires Node.js and npm. Its README says that when a container already has Node.js installed, for example one based on a Node.js image or one using nvm, the feature can be used directly without adding the Node.js feature. In containers with nvm pre-installed, it uses the existing Node.js installation. Kwame's `devcontainer.json` needs only this entry:

```json
"features": {
    "ghcr.io/anthropics/devcontainer-features/claude-code:1": {}
}
```